Approving or rejecting a session's tool calls by hand can be done from Anthropic's command-line tool, which has an interactive viewer with keybindings and an allow/deny prompt. A local viewer is also offered, subject to separate URL and lifetime rules, and it is selected with `--web`. Both belong to one Claude Platform command in the `ant` CLI, spelled with its beta prefix: `ant beta:sessions connect`.